**Where each Claude offering is found and managed**

Model Garden is where Claude Models on Google Cloud (Google managed) appears in the Google Cloud console, listed as Claude models, and that same console is where you manage it. Claude Models on Google Cloud (Anthropic managed) appears as the option labeled **Anthropic managed**. Its management console is the Claude Console at `platform.claude.com`, which you open from the Google Cloud console.